A logistics-planning service built on the Claude API offers Enterprise Frontier Safeguards (EFS) to its freight-company clients. During a routine scheduled check of user profiles, a developer notices that one capability the product depends on is switched off for a single client. In that client's `programs.efs` data, the feature reads `inactive`.

Her first step is to look at her own team's history: did someone remove this client's EFS eligibility mark? Nobody did. When an EFS feature that a platform relies on is `inactive` for a customer and the platform didn't remove the mark, the right move is to ask the platform's Anthropic account team, so she contacts them about this client.

The response differs for a customer who gets zero data retention (ZDR) instead of EFS. There, the rules for stopping ZDR apply.